**`events/list`**

`events/list` is the method through which a Model Context Protocol (MCP) server lists its event types under the Events extension, defined in SEP-3415 (created 2026-10-05) for protocol revision `2026-07-28` and later. Every event type in the list has four parts: a name, an `inputSchema` that describes the subscription arguments, a `payloadSchema`, and the delivery modes that the type supports. The possible modes are poll, push and webhook.